The Usage and Cost tabs in Anthropic's Developer Console display Claude API usage and billing. They break the figures down in three ways: by dollar amount, by token count, and by API key. Both tabs were added to the Developer Console on June 27, 2024.